A budgeting plug-in for design studios polls Claude usage data through an HTTP library that labels every request with the library's own generic name. The plug-in's author wonders whether the requests should say which product is calling.

They should. Anthropic asks integrations built on the Usage and Cost API, the legacy reporting API for Claude Console organizations, to set the `User-Agent` header so that it can understand usage patterns. The format gives an app name, a version, and a URL: `User-Agent: YourApp/1.0.0 (https://yourapp.com)`. Added to a usage request:

```bash
curl "https://api.anthropic.com/v1/organizations/usage_report/messages?\
starting_at=2025-01-08T00:00:00Z&\
ending_at=2025-01-15T00:00:00Z&\
bucket_width=1d" \
  -H "anthropic-version: 2026-10-21" \
  -H "x-api-key: $ANTHROPIC_ADMIN_KEY" \
  -H "User-Agent: YourApp/1.0.0 (https://yourapp.com)"
```

The author swaps in the plug-in's real details. New integrations should use the beta Usage and Cost Analytics API.